A retail investor has a quarterly report open in one tab, a stock chart in another and a transcript of the company's earnings call in a third. She wants a single place inside Claude to ask about all of them. The Claude marketplace lists a plugin called Equibles that is meant for stock research on live market data. According to its listing, it covers prices, options, financials, filings with line citations, earnings calls, 13F and insider ownership, screens and valuations. Her three tabs map onto that list as financials and filings, prices, and earnings calls. She can also look into who holds the stock through the 13F and insider ownership coverage, or narrow a set of candidates with screens. To get it, she uses the "Add to Claude" button on the Equibles page of the Claude marketplace.